**Briefing: why Qodo selected Claude**

**Subject.** Qodo is an Anthropic customer whose products review, test and validate code. This briefing covers its choice of model as reported in Anthropic's customer story on Qodo.

**How the evaluation ran.** Qodo looked for an AI model that could match the rigor of human code review while operating at machine speed. It tested multiple models on four real-world developer workflows: code generation, test creation, refactoring and issue resolution. The customer story reports that Claude consistently delivered superior results, without naming the Claude version used in those tests.

**Benchmark evidence.** Avishay Bikowsky, Product Manager at Qodo, said: "For SWE Bench, we tested multiple models and Claude consistently outperformed." Qodo Command, the company's Claude-powered agent for the command-line interface (CLI), reached the top 5 on the SWE Bench Verified benchmark. That agent handles complex bugs by tracing intricate code paths to fixes that engineers would need hours to find by hand.

**The model named for code review.** Bikowsky credited Claude Sonnet 4 with enabling Qodo to deliver exceptional results in two ways. It identified high-impact code suggestions aligned with company engineering policies, and it described code changes accurately, in ways that accelerate reviewer comprehension.

**Qodo's overall assessment.** Speaking of Claude in general, with no version named, Bikowsky said: "Claude's ability to reason deeply and respect organizational constraints makes it a strong foundation for enterprise-grade development."